Setting `allowed_callers` to `["direct"]` on the Claude API's web search tool makes Claude call search directly, without dynamic filtering, the feature that filters results through code execution. Models that don't support programmatic tool calling require this value; if it's missing, the API responds with a 400 error telling you to set it. In Python:

```python
tools=[{"type": "web_search_20260318", "name": "web_search", "allowed_callers": ["direct"]}]
```